**Q: I keep hearing about some Anthropic report on coding trends for 2026. What is it, and when did it come out?**

That is Anthropic's 2026 Agentic Coding Trends Report. Anthropic introduced it on January 21, 2026, in an article titled "Eight trends defining how software gets built in 2026." The report identified eight trends that Anthropic predicted would define agentic coding, meaning software development carried out with AI coding agents, during 2026. Anthropic said it had analyzed the patterns emerging across the industry to address two questions: how AI is changing the way software gets built, and what engineering leaders should expect in 2026. The eight trends were forecasts made at the start of that year, so they are best read as Anthropic's predictions.